A junior developer has just generated Amazon credentials for a chatbot project and is about to close the browser tab for lunch, planning to come back and copy them afterward.

That plan would leave him without the keys. The README of the Claude Customer Support Agent, a quickstart in Anthropic's anthropics/claude-quickstarts repository, warns that the AWS Access Key ID and Secret Access Key are visible only once, during creation. He should save both securely right away and then paste them into the `.env.local` file in the project's root directory, in place of these placeholders:

```
BAWS_ACCESS_KEY_ID=your_aws_access_key
BAWS_SECRET_ACCESS_KEY=your_aws_secret_key
```

The README adds a second caution that applies after the keys are saved: "Make sure to keep your keys secure and never share them publicly."